`secret_store.approle.role_id` (`CMA_SECRET_STORE__APPROLE__ROLE_ID`) holds the ID of the AppRole role that a self-hosted Claude Managed Agents server logs in to HashiCorp Vault as. It is required with the `approle` login method, and so is `secret_store.approle.secret_id_file`, the path of a file with the role's `secret_id`. `secret_store.approle.mount_path` says where Vault mounts the AppRole method and defaults to `approle`. The group applies only with `secret_store.type: hashicorp_vault`.

```yaml
secret_store:
  type: hashicorp_vault
  prefix: cma/
  address: https://vault.example.com
  approle:
    role_id: example-role-id
    secret_id_file: /run/secrets/vault-secret-id
```